Steps 2 to 4 of Sign in with Claude (beta) cover everything between the callback and a trusted identity: Step 2 checks the callback's `state` and `iss`, Step 3 exchanges the code by sending it with the code verifier to `auth.claude.com`, and Step 4 validates the ID token that comes back. When the sign-in began with a pushed authorization request, meaning that the back end posted its values to `/v1/oauth/par`, these steps draw on the `state`, `nonce` and code verifier that it stored at the time of the push.